**Jurisdiction-specific research in the hiring-review skill**

Anthropic's employment-legal plugin, published in the GitHub repository anthropics/claude-for-legal, includes a skill called hiring-review that reviews offer letters. Step 4 of its workflow deals with the rules that change from one place of work to another. The skill tells Claude to start with the jurisdiction table stored in the plugin's configuration file, `~/.claude/plugins/config/claude-for-legal/employment-legal/CLAUDE.md`, and then to research four common categories for each hire.

The first category is pay transparency. Claude asks whether the jurisdiction requires a salary range in the job posting. If it does, the follow-up question is whether this offer falls within the range that was posted. The current rule has to be researched, including any recent amendments or new enforcement guidance.

The second is ban-the-box, which concerns criminal-history inquiries. The check asks whether the jurisdiction or the locality restricts the timing or the scope of those inquiries.

Salary-history limits come third. Here the question is whether the jurisdiction restricts asking about a candidate's prior salary or relying on it, and Claude is told to look up current rules and recent amendments.

The fourth category covers required offer-letter or onboarding notices. According to the skill, some jurisdictions require specific notices at offer or at hire, such as those under wage-notice statutes or sick-leave notices. Claude is to find out what is currently required and whether a template exists.

Step 4 closes with two instructions that apply to all four categories: "Cite primary sources. Verify currency." The answers for a given hire therefore come from research done at the time of review, with sources checked to be still current.